Caching is one of the considerations that come with interleaved thinking, the Claude feature for reasoning between tool calls. The feature leaves more thinking blocks sitting between tool results in a conversation. As a consequence, dropping one of those blocks, or clearing one, invalidates more of the cache. An application that trims thinking blocks from the history of a tool-call loop should account for that larger invalidation.